**Reviewer's Questions for a Zoom RTMS Backend**

These questions help in reviewing code that receives Zoom RTMS streams, the live media that Zoom sends from meetings, webinars and Video SDK sessions. The answers follow the RTMS lifecycle flow document in the Zoom plugin, which is partner-built and lives in the anthropics/knowledge-work-plugins repository.

*Does the code use the RTMS SDK or manual WebSockets?*
The answer sets the scope of the review. The Zoom plugin's document says the SDK takes care of the lifecycle flow automatically. With manual WebSockets, every step has to be written out, including the handshakes, the client-ready message and the heartbeat replies.

*Can the same stream be connected twice?*
It must not be. Tracking active sessions is marked **CRITICAL** in the document, and its purpose is to prevent duplicate connections to one stream. The reviewer should look for a record of active streams that is checked when an RTMS started event comes in.

*What happens if the SDK is in an invalid state when joining?*
An example borrowed from the Arlo sample catches errors from `client.join(payload)`. When the message contains 'Invalid status', it logs a warning, waits 2000 ms and calls the start handler again:

```javascript
try {
  client.join(payload);
} catch (error) {
  if (error.message?.includes('Invalid status')) {
    console.warn('SDK in invalid state, waiting to retry...');
    
    setTimeout(() => {
      handleRTMSStarted(payload);
    }, 2000);
  }
}
```

The retry goes through `handleRTMSStarted(payload)` and does not call `client.join` directly. In this example, only the 'Invalid status' error triggers it.